**Approving a plan and letting the edits flow**

Kenji refactors a large accounting codebase in small steps. Each time, he has Claude Code draw up a plan, reads it carefully, and then wants the file changes to go ahead without a confirmation for every one. Moving through the options to reach that choice dozens of times a day has started to grate.

A keyboard shortcut covers it. Plan mode is the Claude Code mode in which Claude plans the work, and it offers an option called "auto-accept edits". Claude Code 2.1.2, released January 9, 2026, added Shift+Tab in plan mode as a way to select that option quickly.

Once Kenji is satisfied with a plan, he presses Shift+Tab to select "auto-accept edits". If the shortcut does not behave that way on an older machine, `claude --version` will show whether it runs a version earlier than 2.1.2.